# Review comments on a host setup for Claude Desktop SSH remote sessions

A colleague proposed a setup for a Linux host that Claude Desktop users will reach through a `ProxyJump` host. The devices use Claude Desktop's built-in SSH client, and the host's managed settings turn on Claude Code's sandbox.

**The session limit.** The proposed `sshd_config` includes this line:

```
MaxSessions 1
```

The built-in client needs several sessions on one connection. Raise the limit, for example to OpenSSH's default:

```
MaxSessions 10
```

If the limit has to stay at 1, devices should use the OpenSSH client instead. Also confirm that the SFTP subsystem is on.

**Forwarding turned off on both machines.** That is fine for the session's host, which needs no TCP, Unix socket, agent, or X11 forwarding. It doesn't work for the jump host, which must permit TCP forwarding to the SSH port of the session's host.

**Only `bubblewrap` in the package list.** The sandbox needs `socat` as well. Without one of the two, the sandbox can't start and shell commands run unsandboxed, unless a setting requires the sandbox. Before adding it, check the host: if user namespaces aren't allowed, or logins map to a confined SELinux user, having both packages installed can cause all sandboxed shell commands to fail.

**Outbound rules.** The plan blocks the Anthropic hosts that the Claude Code engine reports to when telemetry isn't disabled, the same ones that a local Code session uses. The session isn't affected by that block. The host must still reach the inference endpoint and, if one is configured, the OTLP collector.